**Q: Two messages from the Rust MCP tutorial client confuse me: `Unable to list tools from server` and a bracketed line with `failed:` in it. Same problem?**

They point to different problems in the Rust client from the Model Context Protocol (MCP) "Build an MCP client" tutorial.

`Unable to list tools from server` concerns the server itself. Verify that it starts successfully and that it communicates over stdio (standard input and output).

A line of the form `[... failed: ...]` in the output means the server rejected a particular tool call. The client shows you the message and also sends it to Claude as a failed `tool_result`, the block that answers a tool request. This gives Claude the chance to retry with different arguments, so a second attempt may follow within the same query.